**We pin `claude-haiku-4-5-20251001` and `claude-opus-4-5-20251101`, and we're trying `claude-mythos-preview`. Are they all covered by OpenTelemetry tracing?**

All three are supported, and OpenTelemetry tracing on Claude Platform has stable status. The supported models, by family:

- Fable: `claude-fable-5-2`, `claude-fable-5-1`, `claude-fable-5`
- Mythos: `claude-mythos-5-2`, `claude-mythos-5-1`, `claude-mythos-5`, `claude-mythos-preview`
- Opus: `claude-opus-5-6`, `claude-opus-5-5`, `claude-opus-5`, `claude-opus-4-8`, `claude-opus-4-7`, `claude-opus-4-6`, `claude-opus-4-5-20251101`
- Sonnet: `claude-sonnet-5-6`, `claude-sonnet-5-5`, `claude-sonnet-5`, `claude-sonnet-4-6`
- Haiku: `claude-haiku-5-5`, `claude-haiku-4-5-20251001`

Your two dated IDs match the list exactly, and `claude-mythos-preview` appears among the Mythos models. Compare any other model you run against these IDs before you rely on tracing for it.